How do you confirm that a Helm install of a Claude Enterprise MCP tunnel has no credentials left? List pods and Secrets and expect none from that install, with renewal pods that stay on Argo CD as the exception. For example, an install whose Secrets are `mcp-tunnel`, `tunnel-connect` and `tunnel-setup` needs all three named in the delete command before the check:

```bash
kubectl -n mcp-tunnel delete secret mcp-tunnel tunnel-connect tunnel-setup
kubectl -n mcp-tunnel get pods,secrets
```